`work.id`, `work.data.id`, and `work.secret` are the fields a Python handler reads from each item that the Claude Managed Agents (beta) work poller yields. They map to the `handle_item()` arguments `work_id`, `session_id`, and `work_secret`, respectively. The method is invoked on a worker created with a working directory:

```python
await client.beta.environments.work.worker(workdir="/workspace").handle_item(
    work_id=work.id,
    environment_id=environment_id,
    session_id=work.data.id,
    environment_key=environment_key,
    work_secret=work.secret,
)
```

The other two arguments, `environment_id` and `environment_key`, come from environment variables rather than the item.